A lawyer facing a claim needs to know how one clause, the indemnity, came to read as it does. The contract has seven amendments and only two touched it. Mode 2 of the amendment-history skill, the provision trace in the commercial-legal plugin of Anthropic's claude-for-legal repository, handles this request:

```
/commercial-legal:amendment-history --provision indemnity
```

Claude is told to show only what changed and to skip entirely any amendment that left the provision untouched, so five of the seven would not appear. The output quotes the original language exactly, with a one-sentence plain-English gloss. Each relevant amendment gets exact "Was" and "Now" quotes and one sentence on the practical effect on the parties. A part headed "Current controlling language" then gives the present text with its section, source document and date.